**Briefing: Anthropic telemetry destinations in Terraform on Claude Platform on AWS**

*The resource.* The Anthropic Terraform provider, in public beta, offers `anthropic_beta_telemetry_destination` for managing an OpenTelemetry destination. A destination belongs to an organization and defines an OTLP/HTTP endpoint, the request headers that go with every delivery, the contents of the exported spans, and the workspaces covered. A workspace's spans are delivered to every enabled destination that covers it. Coverage is set in the `workspaces` argument with `all`, `include` or `exclude`, and three points about it are specific to Claude Platform on AWS.

*Regional reach.* The `all` option covers every current and future workspace, and `exclude` does the same apart from the listed workspaces. On Claude Platform on AWS, both apply to every Region.

*A required action.* To read the destination's workspace list, Terraform needs the `ListAccountTelemetryDestinationWorkspaces` action. When the action is missing, Terraform gives a warning and does not see changes made to the list.

*A partial view.* Terraform's view of the list is limited to the workspaces of your own account and Region. Other workspaces on the list can be removed by an apply that replaces the destination, or by an apply that switches between `all`, `include` and `exclude`. The plan does not show that removal.

These last two points are separate limits. The action decides whether Terraform can read the list at all, while the account and Region limit decides which entries on the list Terraform sees.